A solo developer building a travel-planning agent has decided to show travelers the brief status lines that Claude produces as it works, and she is now looking up the header that goes with the setting. The feature is progress notes from thinking, a beta on the Claude API: with `thinking.display` set to `updates`, the application gets the short progress notes that Claude writes between tool calls. Its beta header is:

```
thinking-display-updates-2026-08-18
```

The name mirrors the setting, with `thinking`, `display` and `updates` followed by the date 2026-08-18. Anthropic's Claude changelog gave this header on September 1, 2026, alongside separate headers for per-message effort and turn-scoped system messages.